A developer maintains a ticket-tagging feature that hundreds of online shops use. It runs on Claude Platform and is classified as a non-promptable offering. Asked to extend enterprise safeguards to the shops, he starts a spreadsheet to vet each one and dreads the weeks it will take.

Most of that vetting isn't required. On Claude Platform, a non-promptable offering can serve all of its end customers, meaning the company's own customers, with Enterprise Frontier Safeguards (EFS). Eligibility is required only of end customers who store their own safety data and review their own Safety Cases.

His spreadsheet can shrink to those shops. He identifies the ones that store their own safety data and review their own Safety Cases and confirms that they are eligible. For a non-promptable offering on a cloud platform, including Claude Platform on AWS, he would first ask the account team which requirements apply.